The code map template in the playground skill of Anthropic's Playground plugin splits the page into two columns. The left panel holds the controls (view presets, layer toggles and connection type filters) and, beneath them, a list of the user's comments, each with a delete button. On the right sits an SVG canvas showing nodes and connections, with zoom controls and a legend in its bottom-left corner. Under the canvas is the prompt output, together with a Copy Prompt button.